**Plugin error types are no longer where they were**

Saoirse publishes internal plugins from a Ruby tool that uses the beta plugins methods. The tool refers to Beta-prefixed error types for cases like a duplicate name or an unfinished scan, and those references need attention when she upgrades.

Version 2.21.0 of the Anthropic Ruby SDK (2026-12-14) added plugins outside beta and reorganized types for beta callers. The errors and details types for these codes lost their Beta prefix and moved out of the beta namespace:

```
plugin_name_taken     registration_pending
scan_failed           scan_pending
skill_name_taken      unsupported_charset
```

Saoirse points each reference at the unprefixed type outside the beta namespace. Two more changes affect her tool. Plugin types that were nested under each use became shared named types. An installation setting's target lost its `organization_member` variant, so she removes that branch.